**`stream_voice_assistant_websocket.py`**

`stream_voice_assistant_websocket.py` is a Python script from the Claude Cookbook that implements a complete conversational voice assistant with Claude and ElevenLabs, described as production-ready. It features microphone recording with Enter-to-stop control, ElevenLabs speech-to-text transcription, Claude streaming with conversation history, WebSocket-based text-to-speech with minimal latency, a custom audio queue for gapless playback, and a continuous conversation loop.